**All my workers are on the new environment key now. What do I pass to retire the old one, the key string itself?**

You pass the key's ID. On self-hosted Claude Managed Agents, look it up with the admin CLI's `list-keys` command, which takes the same `-base-url`, `-env`, and `-key-file` flags as `mint-key`. Then revoke by that ID:

```bash
echo "$ANTHROPIC_API_KEY" | ./cma-server-admin revoke-key \
  -base-url http://127.0.0.1:8400 -env env_01595EKxaaTTGwwY3kyXdtbs \
  -key-id etok_01AbCdEfGhIjKlMnOpQrStUv -key-file -
```

Swap in your own environment and key IDs. `ANTHROPIC_API_KEY` holds the server API key, and the `127.0.0.1:8400` address needs a running port-forward. Confirm first that no worker still uses the old key, because any that does gets a `401` error and gives up its session.